The Activity Feed of the Claude Compliance API does not log a delete event for every removal. It records no `claude_file_deleted` activity for a file that was deleted along with its chat. It also records no `claude_chat_deleted` activity when the organization's retention policy deletes a chat. Finding no such event for an ID therefore does not establish that the file or chat still exists.